**Numeric Limits and Named Practices in a Sample Claude Code Prompt**

The sample user-management REST API prompt in Anthropic's guide "Scaling agentic coding across your organization" states some requirements as numbers and others as practices with no figure attached. The two styles can be compared across four of its headings.

| Heading | Stated as a number | Stated as a practice |
|---|---|---|
| Security | Passwords of at least 8 characters; 5 login attempts per 15 minutes per IP; JWT tokens expiring after 1 hour; refresh tokens expiring after 7 days | Sanitizing input against XSS and SQL injection; CORS configuration for frontend integration; request logging for security auditing |
| Testing | Minimum 90% code coverage | Unit tests for all service functions; integration tests for all API endpoints; test data factories; positive and negative cases; authentication and authorization scenarios |
| Performance | None | Database connection pooling; efficient queries with proper indexing; response caching where appropriate; request timeout handling; memory usage optimization |
| Development standards | None | ESLint configuration; proper error handling; comprehensive logging; clear comments and documentation; a Git-ready project with a proper `.gitignore` |

Security carries the most figures of the four. Its password rule also demands uppercase, lowercase, a number and a special character. In the table, JWT means JSON Web Token, XSS means cross-site scripting, and CORS means cross-origin resource sharing.

Performance is handled without targets, and caching is qualified with the words "where appropriate." Indexing appears twice, because the prompt's database instruction separately requests PostgreSQL tables with proper indexing, constraints and relationships, plus migration scripts.

The closing request is also qualitative. It asks Claude Code for a production-ready API that follows Node.js and REST API best practices and that emphasizes security, maintainability and comprehensive testing.